**An inherited profile with an old sign-in value**

Kwabena has taken over device management at a university library. While reading the profile that his predecessor wrote for the desktop app's LLM gateway, he finds this line and wonders whether it will stop working:

```
inferenceGatewayAuthScheme: "sso"
```

In Claude Desktop on third-party (3P), that value is deprecated. The replacement is a different key:

```
inferenceCredentialKind: "interactive"
```

Nothing is broken for the librarians. The original `"sso"` value keeps working, and no end date has been set, so Kwabena can make the change during his next planned profile update.

Only the value is deprecated, not the key. `inferenceGatewayAuthScheme` still sets how the gateway credential is sent, with `bearer` (the default, as `Authorization: Bearer`) or `x-api-key` (as an `x-api-key` header).